**Briefing: the webinar "How Warp builds self improving agents on Claude"**

*Format.* This is an on-demand webinar on claude.com.

*Presenters.* Zach Lloyd, founder and CEO of Warp, joins Anthropic's Applied AI team for a technical look at self-improvement loops for agents. The featured speakers are Lloyd, Carly Ryan of Applied AI at Anthropic, and Tina Karraz, Growth AE at Anthropic.

*Premise.* The webinar page draws a contrast. Most teams, it says, "deploy an agent, watch it work, and move on." Warp took a different route and built agents on Claude that study the way a team corrects them, then rewrite their own skills so that they do better next time.

*Scope.* The session addresses three linked problems:

1. How to capture the feedback signals that people give an agent.
2. How to convert those signals into updates to the agent's skills.
3. How to grow agents from one-off helpers into systems that compound across an organization.

Under the third heading, the webinar explains how a single agent use case can become a repeatable automation pattern that several teams apply.

*Demonstrations.* Two of Warp's own agents are among the live demos. One is its PR review agent. The other is a social listening bot, which Warp uses to bring agentic workflows into community management.